**Q: My Python script creates a Claude message batch and the call returns, but there are no answers in it. How do I wait until it's done?**

The Message Batches API is asynchronous, so creating a batch gives you a batch object while the work continues. Poll it: retrieve the batch by its ID in a loop, stop once `processing_status` equals `"ended"`, and sleep between checks.

```python
import time

while True:
    batch = client.messages.batches.retrieve(message_batch.id)
    if batch.processing_status == "ended":
        break
    time.sleep(60)
```

Here `client` is `anthropic.Anthropic()` and `message_batch` is what `client.messages.batches.create(...)` returned. The 60-second sleep is an example interval. Read the status from the newly retrieved `batch` on each pass. After the loop exits, fetch the output with `client.messages.batches.results(message_batch.id)`.